**How Prompt Caching Works on Claude Platform**

Claude does not begin writing a response the moment a prompt arrives. It first converts the prompt into an internal working state, a step known as prefill, and prefill is the expensive part of handling input. Prompt caching stores that state, called the key–value cache or KV cache. When a later request opens with the same prefix, meaning the same leading stretch of prompt, Claude reads the stored state back and skips the recomputation. A cache read is billed at a fraction of the full input price, and the read price differs from model to model.

Three constraints decide whether a read is possible. The cache is pinned to one specific model. The match must be byte-exact across the full span of the prompt. The cache also has a limited time-to-live (TTL). Forked conversations inherit these rules: a subagent or branch shares its parent's cache only if its prefix is byte-identical, it runs on the same model, and it uses the same effort.

Byte-exact matching shapes how a request should be laid out. Anthropic advises placing static context, which is the tool definitions and the system prompt, at the front, with the growing conversation behind it. A dynamic timestamp or ID in the system prompt can change between calls and break the cache, so such values belong outside the prefix. New system instructions can be added as a message mid-conversation, which preserves the cache where an edit to the system prompt would not.

The 5-minute TTL counts from the start of the request. If an agent waits longer than 5 minutes on tool calls or subagent requests, the parent's cache expires, and the next turn rewrites it at 1.25× the normal input price (2× for a 1-hour cache). Anthropic suggests considering a 1-hour TTL on the prefix for such agents.